**`re-sent with a different set of thinking blocks`**

The request diff script `prefix_diff.py` prints this warning when debugging preserved thinking on the Claude API:

```
! messages[i] re-sent with a different set of thinking blocks
```

It says that a message came back carrying other `thinking` blocks than before. Likely culprits:

- filters on `type == "thinking"`
- serializers that drop unknown block types or skip empty `thinking` blocks
- a hand-rolled stream parser that loses the `signature_delta`
- strip-and-retry logic that keeps no record